An instructional designer testing a civics lesson wonders why the standards lookup must be told which state the class is in. In the Learning Commons Knowledge Graph, Social Studies standards live only under the U.S. state and never under `Multi-State`. For that reason Anthropic's `k12-lesson-plan-creation` skill makes the `jurisdiction` parameter required for this subject, alongside `academicSubject="Social Studies"`, when Claude calls `find_standard_statement`. A keyword search takes this shape:

```
find_standard_statement(keywords=["<word or phrase>"], academicSubject="Social Studies", jurisdiction="<state>")
```

The skill's general rule for all subjects is to pass `academicSubject` and `jurisdiction` when they are known. Social Studies is the subject where it marks the state as required.